The Code with Claude session on building a proactive agent workflow with Claude Code was billed with a demonstration and a lesson. The demonstration was a single routine built end to end; routines, in the session description's words, turn Claude Code into a proactive teammate. The lesson covered the decisions behind any routine, which the billing sorted into three kinds: trigger, context and steering.